**Q: I'm fairly new to Claude and had Haiku 4.5 picked as my model on the Free plan. My understanding is that I got moved to a newer Haiku and didn't lose anything when 4.5 was taken off the menu. Is that correct?**

Yes. When Claude Haiku 4.5 was removed from the model selector (the menu for choosing a model) on Oct 29, 2026, Free, Pro, and Max users who had it selected were switched to Claude Haiku 5.5. Anthropic's changelog entry put it this way: "If Haiku 4.5 is your selected model, you're switched to Haiku 5.5, and nothing is deleted." Your Free account falls under that statement.